**Is self-hosted Managed Agents open to anyone with a Claude Console login?**

*I assumed that having an account was enough and that I could start whenever I wanted.*

An account alone isn't enough, because self-hosted Claude Managed Agents requires access. The way to request it is to contact your Anthropic account team.

Before you do, check whether one of your organizations was already granted access. If you belong to a Claude Console organization that has it, sign in to the Claude Console at https://platform.claude.com and switch to that organization. This matters if you're a member of several organizations: the one to select is the one that holds the access. If none of yours has it, the account team is the place to ask.